On `workflow_run.status_ended`, the `result` field reports how a workflow run ended in Claude Managed Agents (beta). A workflow run is one execution of a program that an agent wrote, and this event is always the last of its `workflow_run.*` events. A run whose workflow finished running looks like this:

```json
{
  "type": "workflow_run.status_ended",
  "id": "sevt_01ghi...",
  "workflow_run_id": "wrun_01J8XkN5uT3vHpLqRfWdY2",
  "result": { "type": "completed" },
  "processed_at": "2026-10-09T14:09:12Z"
}
```

An error result has the form `{"type": "error", "error": {"type": "timeout_error", "message": "..."}}`, and its `message` is safe to log.